**Q: I'm writing an on-call runbook for self-hosted Claude Managed Agents on Docker Compose. How urgent is a full Docker disk, and what's the sequence?**

Treat it as urgent. PostgreSQL shares that disk with the session volumes and can stop within minutes once it's full. From that point reads fail along with writes. The recovery has six stages, in this order:

1. Pick the volume of a session that you no longer need.
2. Stop that session's container, plus the container of any session that's filling the disk.
3. Copy the volume's files to another disk if you want them (optional).
4. Delete the volume, which removes its files permanently.
5. Restart the database and start the stack.
6. Keep the disk from refilling: interrupt the session if an agent's command caused it, then free more space.